**The seller only sent us aggregate numbers. What data does Anthropic's unit-economics skill consider most worth chasing?**

Cohort data. The unit-economics skill, in the private-equity plugin of anthropics/financial-services, calls cohort analysis "the single most important view for revenue quality" and tells Claude to push for this data. Claude builds a matrix with one row per annual cohort and columns running from Year 0 onward. In the skill's example, the 2020 cohort shows $1.0M in Year 0, $1.1M in Year 1, $1.2M in Year 2 and $1.1M in Year 3. The matrix is shown in both absolute dollars and an indexed view where Year 0 = 100%. The skill also says to always ask for raw customer-level data if available, because aggregate metrics can hide problems.